A grant-writing tool has been moving nonprofits over to paying for their own Claude usage. The developer wants a report showing whose traffic is now customer-funded, and she searches in vain for a payer option in the usage data.

The Usage and Cost Analytics API offers neither a field nor a filter for who paid. For an app using Linked billing in Claude Platform OAuth (beta), the payer is inferred from two fields on the cost endpoint. `amount` is the cost to the app's organization and is 0 for a request the customer pays for. `list_amount` is the list price in either case.

She groups by `user_profile_id` alone, omits `time_bucket_width`, and gets a row for each profile with usage in the range. Where `amount` is 0 and `list_amount` is above 0, the customer usually paid for all of it. Since that holds usually and not always, her report marks such rows as likely customer-paid.